**From claimed session to deleted sandbox: the Archil EDGAR lifecycle**

Every managed-agent session in the Archil EDGAR demo (anthropics/claude-quickstarts) gets a sandbox of its own that exists only while the session works. A host process claims work from an ordinary self-hosted environment by running `ant beta:worker poll`. For each claim, a fresh Archil sandbox is created, the disk is attached at `/mnt/edgar` with `archil mount --shared`, and `archil checkout reports/<session>` reserves that session's report directory. Next, `ant beta:worker run` serves the session until it idles, after which come check-in, unmount and deletion. The script that carries out this sequence is `on-work.py`.